Earnings per share (EPS) can be materially affected by changes in a company's share count. Dilution from stock compensation or from converts (convertible securities) is one route, and share buybacks are another. For this reason share count matters whenever a financial model is updated, a warning that appears in the model-update skill in Anthropic's GitHub repository anthropics/financial-services.